Checking Claude API limits can be done by a person or by a program. Someone who wants to see the current values can visit platform.claude.com/spending/rate-limits, the Claude Console's Rate limits page. For software that needs to read those limits, or to set limits on a workspace, the tool is the Rate Limits API.